A passing eval on a nightly batch job says nothing about whether a different model or lower effort is safe for the same project's interactive Claude API path. That path is a separate workload, and no test has measured it. Tradeoff levers there, the ones that exchange cost for intelligence, stay on hold until an eval exercises that path too. The rule behind this in `/claude-api cost-optimize` is that validation extends only to the traffic class an eval covers.